Before citing a request pair as proof that a Claude Opus 5.5 harness keeps its reasoning valid, confirm that the later request carried a `thinking` block. The opening pair of a conversation commonly carries none, and neither do requests from a harness that strips thinking, so such pairs prove nothing about preserved thinking on the Claude API. The Python diff script `prefix_diff.py` gives the count on this line, where N must exceed 0:

```text
replayed thinking blocks in the later request: N
```